**The Research Desk workshop, act by act**

Anthropic's Research Desk workshop (`research-desk/` in the GitHub repository anthropics/cwc-workshops) builds an equity research desk on Claude Managed Agents in six acts. Four of the acts depend on numbered code stubs, called TODOs, and two have none.

**Act 1, Say hello.** TODOs 1 and 2 make the chat with the head of research work.

**Act 2, Staff the desk.** TODOs 3 and 4 both live in `src/lib/provision.ts`. TODO 3 gives the filing analyst agent a multiagent coordinator roster and an attached skill. Its lesson is that a sub-agent is simply an agent, and the coordinator lists it.

**Act 3, One company, done properly.** TODO 5 is in `src/lib/analysis.ts` and TODO 6 is in `src/lib/sessions.ts`. From this act onward the Scorecards tab needs the bounded fan-out in `analyzeMany`, which is why that function ships already implemented and is not left as a stub.

**Act 4, The desk's training manual.** No TODO applies. The participant edits the skill and publishes a version.

**Act 5, Talk to the head of research.** TODO 7, in `src/lib/orchestrator.ts`, answers the dispatch tool call. The workshop suggests reading `analyzeMany` on reaching this act.

**Act 6, The standing desk.** This act also has no TODO.

When the sixth act is done, the participant can put portfolio questions to a head-of-research agent, which dispatches filing analysts from a pool on demand. A memory store gathers the desk's knowledge across runs, and a weekly memo writes itself.